**What a customer must approve before an app can refresh**

Holding a refresh token on a customer billing connection depends on what the customer approved. Approval of `billing:attribution` alone in Claude Platform OAuth (beta) yields a token response with neither `refresh_token` nor `refresh_token_expires_in`, the field that counts the refresh token's remaining seconds. Both come back once the approval includes `offline_access`. That scope isn't sent by itself on a billing connection; the request pairs it as `billing:attribution offline_access`.